**Pinning a plugin marketplace in Claude Desktop on 3P**

A pin fixes exactly which version of a plugin marketplace reaches devices. A marketplace is a `marketplace.json` catalog that lists Claude plugins, and the pin goes on its entry in your configuration. Git marketplaces are pinned with a full commit SHA in `ref`, and `url` marketplaces are pinned with `manifestSha256`, the hex SHA-256 of `marketplace.json`. A git marketplace with no pin tracks the branch or tag named in `ref`, or the default branch when `ref` is absent.

This entry is pinned to one commit:

```json
{
  "source": "github",
  "repo": "acme-corp/claude-plugins",
  "ref": "a1b2c3d4e5f6a7b8c9d0e1f2a3b4c5d6e7f8a9b0",
  "credentialKind": "userGit",
  "installationPreference": "auto_install"
}
```